Chat exports run before December 11, 2026 could be incomplete, because file IDs with the `claude_file_` prefix drew a 400 response, `Invalid claude_gen_file_id format`. No code change is needed in integrations that pass these IDs to the file endpoints. Recovery means retrying the rejected IDs, or re-exporting the chats and downloading the missing files when the IDs were not saved. As announced on December 28, 2026, the Compliance API's generated-file download and metadata endpoints take every ID listed in a message's `generated_files` array.